**MCP bundle paths and URLs in a Claude Code plugin's `mcpServers`**

An MCP bundle is a `.mcpb` or `.dxt` file that a Claude Code plugin can name in the `mcpServers` key of `plugin.json`. For a bundle path, Claude Code extracts the bundle into `mcpb/` under the plugins root and reads the server config from it. For a bundle URL, such as `"https://example.com/server.mcpb"`, Claude Code downloads the file first and then extracts and reads it the same way. Bundle paths and URLs ending in any extension other than `.mcpb` or `.dxt` fail validation.

```json
{
  "mcpServers": "./bundle.mcpb"
}
```